# Three Pitch Deck Slide Types Compared

`slide-templates.md`, the content mapping reference for the Pitch Agent's pitch-deck skill in Anthropic's `anthropics/financial-services` repository, lists typical content and a formatting principle for common slide types. A given template may differ, and its actual structure is the one to follow.

| | Competitive landscape | Financial summary | Transaction comparables |
|---|---|---|---|
| Tables | Comparison table with competitors as columns | Historical financials (actuals) and projected financials (estimates) | Transactions with date, target, acquirer and deal value |
| Measures | Feature/capability rows, plus revenue, growth and market share if available | Revenue, Growth %, Margins, EBITDA | EV/Revenue and EV/EBITDA multiples (EV is enterprise value) |
| Other content | Key observations or positioning notes | Headline metric callouts, growth rates and margins, optional trend charts | Summary statistics and an implied valuation for the subject company |

The formatting principles differ in what they make visible. On a competitive landscape slide, it is the subject company that should stand apart from its competitors. Bold text, a border, a different background color or a position in the rightmost column are the examples given.

A financial summary slide separates time periods instead. Historical data is marked A (actual), projected data is marked E (estimate), and the distinction must be clear. The example header row reads `Metric | FY[Year-2] | FY[Year-1] | FY[Year]A | FY[Year+1]E | FY[Year+2]E`.

For transaction comparables, the principle is to include summary statistics for the multiples: mean, median, high and low.